Microsoft Foundry (hosted on Azure) provides on-demand compaction in beta through the Messages API for seven models: Claude Opus 5.5, Claude Opus 5, Claude Opus 4.8, Claude Sonnet 5.6, Claude Sonnet 5.5, Claude Sonnet 5, and Claude Haiku 5.5. On-demand compaction lets the application decide when a conversation gets summarized. It sends one request with the `compaction` parameter, and Claude responds with a summary block that takes the place of the summarized messages.